The manager of a touring folk band looks after the group's YouTube channel. Each month she wants two things: a reading of how the band's own channel is doing, and a maintained list of similar acts to keep an eye on.

Both jobs appear in the Claude marketplace listing for vidIQ. The listing says the connector lets Claude analyze connected channels with YouTube Analytics, and that it lets Claude manage competitor watchlists, meaning lists of competitors to follow.

The first capability carries a condition. The YouTube Analytics analysis is described for connected channels, so it is the band's channel, once connected, that Claude would analyze this way. For the similar acts, the watchlist is the matching feature. She would start by adding vidIQ with the listing's "Add to Claude" button and then ask Claude for either task.